**What's the core of a managed config for Bedrock?**

*I write our MDM payloads by hand. For Claude Desktop on 3P on Amazon Bedrock, what has to be in there? I was also thinking of including both a profile and a bearer token.*

Three things form the core: `inferenceProvider` set to `bedrock`, a region, and exactly one credential source. Include either the profile or the token, not both. This `.mobileconfig` fragment uses a named profile:

```xml
<key>inferenceProvider</key>
<string>bedrock</string>
<key>inferenceBedrockRegion</key>
<string>us-west-2</string>
<key>inferenceBedrockProfile</key>
<string>claude-desktop</string>
<key>inferenceModels</key>
<string>["us.anthropic.claude-sonnet-5"]</string>
```

If several credentials are configured anyway, the app takes the first one present in this order: identity provider sign-in, in-app AWS sign-in, named profile, credential helper, bearer token. Setting `inferenceCredentialKind` explicitly removes that ambiguity.